Which country, when the project kicked off, when the first person should start, how many hires are planned over 12 months and in what roles: these basics sit at the top of a YAML file, right after the work-product header. They are stored as `country`, `country_slug` (lowercase-hyphenated), `kickoff_date`, `first_hire_target` (an ISO date or "TBD"), `headcount_12mo` and `roles`. The file is the expansion tracker defined by the international-expansion skill in the employment-legal plugin of Anthropic's claude-for-legal repository.